Kwame looks after the website of a regional museum. Years ago someone edited the file that tells bots which parts of the site they may visit, and he is unsure whether it now shuts out the bots that AI companies send.

That file is robots.txt, and the `ai-crawler-check` skill in Atlan's "AEO Skills: AI Visibility Audit and Reports" plugin for Claude reads it for exactly this purpose. The skill checks which AI crawlers, such as GPTBot, ClaudeBot and PerplexityBot, the site's robots.txt allows, and it gives the lines to change. It is meant for moments when a user asks whether AI can see or crawl their pages. Kwame gets the specific lines from the skill and can edit the museum's robots.txt with them.